API keys, cloud sessions already running and scheduled routines all survive a Claude Enterprise sign-out made by API, so an administrator has to review them separately. What does get ended is the member's sign-in sessions and trusted devices across every browser and device, plus their OAuth tokens for the organization. The beta Admin API call with this scope is:

```
POST /v1/organizations/users/{user_id}/sign_out
```